Wei, a mechanical engineer, told Claude that his partner is "really into skincare lately" and wishes the suggestions were more personal. That description is a good start, but it names a category. Claude's gift suggestions become more targeted as the context gets more specific, so the fix is to add what he has actually noticed. "Just started using retinol and complains about dry winter skin" is better, because it gives Claude a particular habit and a particular annoyance to work with. Wei can do the same for everyone he is shopping for, replacing broad labels with small observations about what they use, do each day or grumble about. Even minor details help Claude move past generic category gifts toward items that show he has been paying attention.